A hobbyist holding an early copy of Anthropic's browser automation example finds that it looks in the wrong folder for its helper scripts and key mappings. Both problems were fixed on 10/6/25 in `browser_use_demo/tools/browser.py`, part of the browser-use-demo in the anthropics/claude-quickstarts repository.

The first fix corrected the path to the directory holding the JavaScript utility files:

```python
# before
Path(__file__).parent / "browser_tool_utils"
# after
Path(__file__).parent.parent / "browser_tool_utils"
```

The second corrected the import path for `browser_key_map`, which supplies KEY_MAP. It changed from `.browser_tool_utils.browser_key_map` to `..browser_tool_utils.browser_key_map`.

Each fix reaches one level higher. `browser.py` sits in `browser_use_demo/tools/`, while the utilities sit in `browser_use_demo/browser_tool_utils/`, so the original paths pointed inside `tools/`. The hobbyist can check both lines against these versions.